**Shrinking an overgrown project instruction file in Claude Code**

When always-on project instructions in Claude Code have grown to include long reference content, such as a full API style guide, that content can move into a skill so that it loads on demand. The target for what remains in CLAUDE.md is fewer than 200 lines. To get suggestions about what to cut from a checked-in CLAUDE.md, run `/doctor`, which proposes trims.